**A saved restore point that a new run can't use**

Mei writes documentation tooling. On Monday her Python agent, built with the Claude Agent SDK, rewrote several pages, and she logged the ID of the starting message. On Tuesday she plans to launch a brand-new session and pass it that ID to get the old pages back.

That plan doesn't fit how file checkpointing works. A checkpoint is a prompt that starts a turn, identified by its user message's UUID, and checkpoints are tied to the session that created them. Mei therefore needs Monday's session ID as well, available as `session_id` on the `ResultMessage`, and she must resume that same session:

```python
async with ClaudeSDKClient(
    ClaudeAgentOptions(enable_file_checkpointing=True, resume=session_id)
) as client:
    await client.query("")
    async for message in client.receive_response():
        await client.rewind_files(checkpoint_id)
        break
```

Her logger now stores both IDs together.